**I got my Claude export email on Friday and planned to download it Monday. These links stay good for a week or so, right?**

No, a Claude data export link expires 24 hours after it's created, so Friday's link will be dead by Monday. It may also work only once, which is why you should download the file as soon as the email arrives. An expired link is usually easy to replace: repeat the export process from Settings > Privacy on the web app or Claude Desktop, click "Export data", and a new link is emailed to you. The exception is a link that was sent because your personal account closed. That export can't be repeated.